**My Google credentials JSON is on the Docker host. Does the Compose install of self-hosted Claude Managed Agents need anything more to use it?**

Yes. On Docker Compose, every variable and every file that makes up a cloud provider's credential must be passed to the server. For your case under `inference.provider: vertex`, that is two things: the `GOOGLE_APPLICATION_CREDENTIALS` variable and the file it names. The rule applies equally to other clouds, such as `ANTHROPIC_FOUNDRY_API_KEY` for Microsoft Foundry.

If passing them meant editing `.env` or `docker-compose.yml`, apply the change with `docker compose up -d`, since a restart doesn't reread those two files. Kubernetes installs work differently: the server chart passes no AWS, Google Cloud, or Azure variables, and workload identity is used there.